The Anthropic and Andela "Scheduled tasks" webinar, set for Dec 22, 2026, lists three live demos under the heading "What it looks like on real work". They are a weekly digest, an inbox watch that flags urgent requests, and a morning brief that learns from the user's replies. Anthropic states that all demo data is fictional. The session's subject is having Claude run recurring work on a schedule.